**Q: In PowerShell I've always installed Claude Code with `irm https://claude.ai/install.ps1 | iex`. Is that the only form? I want the stable release this time.**

That form installs the latest version. To hand the Claude Code native installer an argument in Windows PowerShell, turn the downloaded script into a scriptblock, invoke it with `&`, and put the argument at the end:

```powershell
& ([scriptblock]::Create((irm https://claude.ai/install.ps1))) stable
```

The `stable` channel is typically about one week old and skips releases with major regressions, and choosing it here makes it your default for auto-updates. The same pattern installs an exact version when you swap in a number:

```powershell
& ([scriptblock]::Create((irm https://claude.ai/install.ps1))) 2.1.89
```